**Keeping partial output when there is no resumption token**

You may want to keep the finished blocks of an interrupted turn even though no token can resume it. Clean up the turn, keep its complete blocks, and follow them with a new `user` message. Any half-written block stays hidden from Claude unless you place a copy of its words in a `text` block that closes the `assistant` message. This is the "Ask Claude to continue" option of Resumable Messages on Claude Platform (beta header `resumption-2026-10-08`).